**Decision guide: connector restriction, domain claiming, or data loss prevention**

An organization on Claude Enterprise with a verified domain may find that employees also hold personal Claude accounts. The right control depends on the problem to be solved.

**People might attach work services to the wrong Claude account by mistake.** Use "Restrict verified-domain connectors to your enterprise". It stops Claude accounts outside the Enterprise organization from connecting supported services, such as Gmail and Slack, with an email address on a verified domain, which keeps company data from flowing into personal accounts through connectors. Every Claude account stays where it is, and the only thing limited is which accounts may make those connections.

**Personal Claude accounts on your domain should move into the organization.** That is the job of domain claiming. It closes the existing personal accounts on the domain and lets each person bring what they can into the Enterprise workspace. The connector restriction closes no accounts.

**Someone might move data on purpose.** The connector restriction isn't the answer. It guards against accidentally connecting a work account to the wrong Claude account, it is no control against deliberate data movement, and it doesn't replace data loss prevention.

**You want a change that you can undo.** The connector restriction qualifies. An admin enables it under Connector domain restriction by toggling on "Restrict verified-domain connectors to your enterprise" and can switch it off again at any time. Domain capture is a separate feature and can't be reversed once enabled.